**`POST https://api.zoom.us/v2/users/me/meetings` in the Zoom plugin's sample bot**

`https://api.zoom.us/v2/users/me/meetings` is the endpoint that the Zoom plugin's sample Team Chat bot, in Anthropic's knowledge-work-plugins repository, calls with POST to create a meeting. The request carries a user access token in an `Authorization: Bearer` header. Its JSON body has `topic`, `start_time`, `duration` and `type: 2`, which denotes a scheduled meeting.

```javascript
const meeting = await fetch('https://api.zoom.us/v2/users/me/meetings', {
  method: 'POST',
  headers: {
    'Authorization': `Bearer ${userAccessToken}`,
    'Content-Type': 'application/json'
  },
  body: JSON.stringify({
    topic,
    type: 2, // Scheduled meeting
    start_time,
    duration
  })
});
```